**F6 seems dead in Claude Slides. Is the shortcut broken?**

*I keep pressing it to move around the editor and nothing in my deck responds. I'm on Windows, if that matters.*

Your browser may be taking the key. Some browsers keep F6 for their own toolbars, so Claude Docs, Claude Slides, and Claude Design each also accept a second combination. On Windows that's Ctrl+F6, and on a Mac it's Cmd+F6. Use it whenever F6 alone does nothing. In Claude Slides and Claude Design, it moves to the next area of the editor, and adding Shift moves to the previous area. In Claude Docs, it moves from selected text to the formatting toolbar, and Shift isn't supported there.